# Deployment review: four corrections to a browser agent's container plan

A team has built a Python agent on the Claude SDK browser toolset, the beta class in the Python and TypeScript SDKs that connects Claude's browser use tool to a driver you supply. Their plan draws four comments.

**Plan: "One long-lived container serves all sessions, as root, with the project folder mounted."**
Each session needs its own dedicated, minimal-privilege container or VM. Run as a non-root user, and make the root filesystem read-only where the browser allows it. The only host mounts should be the upload and download directories you configured, if there are any. Leave credentials out of the environment, and share no filesystem with other tools Claude can call.

**Plan: "Reuse a developer's browser profile to skip logins."**
Start from a fresh profile. It must not be signed in to any account whose data or actions you wouldn't hand to Claude. The `javascript_exec` member, which runs script in the page, acts with that page's authority: its cookies, storage, and signed-in sessions.

**Plan: "The agent script runs next to the browser."**
Move it out of the browser's container, since it holds the API key and the conversation. The tool runner and `tool_result` (TypeScript: `toolResult`) execute the toolset in that script's process. After the move, the browser and toolset have separate filesystems, so the browser counts as remote.

**Plan: "Enable `file_upload` and rely on `BetaLocalFilePolicy`."**
That policy (TypeScript: `BetaNodeFilePolicy`) checks paths where the SDK process runs, while a remote browser uses its own filesystem. The SDK can't detect remoteness. Leave `file_upload` off unless the driver checks upload paths on the browser's side with its own `BetaFilePolicy`. Refuse downloads unless the browser's host has the setup that confines them.